Download first and drop the beta second when leaving self-hosted Claude Managed Agents 0.20.0 for a redeployed older release. The download follows two earlier moves: agents get no new work, and their sessions finish. It can't wait until after the rollback, since the old release has no way to serve those outputs. The beta that clients then stop sending, which the old release can refuse, is `self-hosted-files-2026-12-09`. These steps apply to anyone who used the Files API on 0.20.0.